**Turn-scoped and mid-conversation system messages**

System messages placed in `messages` let a Claude Fable 5.1 application steer the model without failing the Claude API's prefix check, which requires everything before a thinking block to be unchanged. A mid-conversation system message changes instructions or tools in place of rewriting `system` or `tools`. A turn-scoped system message carries a per-turn reminder: it has `clear_at: "next_user_message"`, is in beta, and requires the header `mid-conversation-system-clear-at-2026-08-21`. In Python:

```python
reminder = "Please remove all mannered prose."
messages.append(
    {"role": "system", "content": reminder, "clear_at": "next_user_message"}
)
```

Earlier copies stay in the array unchanged, and the API clears them.